Prebuilt and custom skills share one limit in Claude Managed Agents: up to 500 per session, counted together. The prebuilt skills are `xlsx`, `docx`, `pptx` and `pdf`, and each is worth adding when the job produces that kind of artifact. Custom skills are referenced by `skill_id`. A session using all four prebuilt skills would have room for 496 custom ones.